The board of a community development nonprofit is deciding whether its staff should rely on a state data tool, and the treasurer asks whether anyone actually uses it. The Claude marketplace listing for Maryland Community Compass, the State of Maryland's free neighborhood development platform, gives two figures. According to the listing, the platform has served tens of thousands of users since December 2025, and over the same period it has helped guide millions of dollars in state funding. The treasurer should record these as the listing's own claims, dated from December 2025 and stated as rough magnitudes. The listing says the platform "helped guide" the funding, and that wording is the one to repeat in the board minutes.